**Flagging automated sign-ins that carry admin power**

Lucas administers his company's Anthropic organization and wants a list of the outside systems that were granted administrative reach rather than plain model access. His first script reports some records as corrupt because their permissions are blank.

The information sits in the Claude API's compliance activities feed, `GET /v1/compliance/activities`. A `platform_federation_rule_created` activity logs a new OIDC federation rule, which lets tokens from an external identity provider authenticate as a service account, a user or an OAuth app. Its `oauth_scope` field holds the OAuth scopes that tokens minted through the rule carry, such as "workspace:inference" or "org:admin".

The scopes are space-separated in a single string, so Lucas splits on spaces before looking for "org:admin". The blank records are valid when `target_type` is "oauth_app". A rule of that kind issues no tokens, and its `oauth_scope` is empty for that reason.